Code that grabs the answer with `content[0].text` assumes that the first block of a Messages API response is text. On Claude Sonnet 5.6 that assumption can fail on any response, since `thinking` blocks may arrive ahead of the answer, and the read then breaks. The fix is to select blocks by kind instead of by position. With `response` as the Python SDK result of `client.messages.create`:

```python
for block in response.content:
    if block.type == "text":
        print(block.text)
```

The property that makes the selection possible is each block's `type`.